**Code Review: Cache Breakpoints in a Python Agent Loop (Claude API)**

The change under review adds prompt caching to an agent loop built on the `anthropic` Python package. Each request now sends `system` and `messages` in place of `prompt` and `history`.

```python
system = [{"type": "text", "text": prompt, "cache_control": {"type": "ephemeral"}}]
...
messages = list(history)
for k in {0, len(messages) - 1}:
    *before, last = messages[k]["content"]
    messages[k] = {"role": "user", "content": [*before, {**last, "cache_control": {"type": "ephemeral"}}]}
```

**Placement.** The code sets three explicit breakpoints: on the system prompt, the first user turn and the newest user turn. A breakpoint marks where a cacheable prefix ends, and the prefix is the opening part of the prompt that repeats between calls, covering tools, system prompt and prior messages. For the two user turns, the marker goes on the last content block of the message.

**Count.** The Claude API allows up to four explicit breakpoints, so three fit. Using several is justified here because these parts change at different rates. When a later part changes, the earlier ones can still be read from the cache.

**Copying.** Markers are added to a fresh copy of the history on each request, and the marked messages are rebuilt rather than edited in place. `history` itself never collects markers from earlier calls.

**Follow-up risk.** If this loop later adopts context editing, which clears old tool results or thinking blocks the model no longer needs, the two features interact. Each clear restarts the cache at that point, so the next call reads everything after it cold. On the 5.5 models, context editing leaves earlier thinking valid.

Approved, pending an eval run with caching on and off.